**Q: What kinds of tools can the Operations plugin in Anthropic's knowledge-work-plugins repo connect to? Full list, please.**

It defines eight connector categories. Each has a placeholder, a name starting with `~~` that plugin files use to mean whichever tool you connected in that category:

| Category | Placeholder |
|---|---|
| Calendar | `~~calendar` |
| Chat | `~~chat` |
| Email | `~~email` |
| ITSM | `~~ITSM` |
| Knowledge base | `~~knowledge base` |
| Project tracker | `~~project tracker` |
| Procurement | `~~procurement` |
| Office suite | `~~office suite` |

Three of the placeholders contain a space (`~~knowledge base`, `~~project tracker` and `~~office suite`), and `~~ITSM` is the only one written in capitals. The Operations plugin's `.mcp.json` pre-configures specific MCP servers, though any MCP server in a given category works.